A custom tool written with the Agent SDK in Python declares what it is called, text that guides the model, and the inputs it accepts. The inputs are expressed as a schema of Python types. A Slack tool with two string inputs, as in Anthropic's agent-sdk-workshop, uses this schema:

```python
{"channel": str, "message": str}
```

Name, description and schema, in that order, are the three arguments passed to the `@tool` decorator placed above the function.